Exams are three weeks away, and Ms. Okafor's Spanish students have asked for something to revise from. Her usual handout is a vocabulary list that few of them use.

The Study/Revision Guide option in Lesson 4 of Claude Academy's AI Fluency for Educators course fits her need. She references the lecture topic, describes how her students typically study, explains which study aids have worked well or poorly, and indicates whether the guide is for independent study or guided review. Working with the AI, she identifies the key concepts to master, develops self-check questions at varying difficulty levels, asks it to anticipate common misconceptions, and creates connections to other course topics. Before distributing the guide, she runs the final check: accurate answer keys, alignment with her assessments, accessibility and clarity, and any citations needed.